`disallowed_tools` in the Python Claude Agent SDK removes tools entirely from Claude's context. It differs from `allowed_tools`, the list of tools that Claude can use without asking for approval. A tool that is merely absent from `allowed_tools` remains available and requires approval before use, while read-only tools such as `Read` are always allowed by default. Adding a tool to `disallowed_tools` is what takes it away.